An orchestra's new developer has confirmed that the secret a former contractor saved for the sheet-music service should give way to hers. Adding it failed with `credential_already_exists` (`409`) from the Claude Tag API (beta, Claude Enterprise organizations only), since the Bundle already holds a credential for those hosts and path prefixes. `error.details.credential_id` gives its ID.

She compares the two credentials' types next.

- **Same type:** update the existing credential with her secret and settings, and send `null` for each optional field she doesn't use.
- **Different type:** delete the existing credential, then resend her request.

The second route carries more risk. Deleting can't be undone, and the resent request can still fail with another error. On either route, the contractor's secret can't be restored.